**Stating today's method without a cutoff date**

Authors of Agent Skills on Claude Platform sometimes need to mention both a new API and the one it replaced. Tying the choice to the calendar, as in old API before August 2025 and new API afterward, produces text that goes out of date and turns incorrect. Writing the present approach directly, with no condition attached, avoids the problem. The earlier approach can still be recorded for history in its own part of the Skill, away from the main instructions that Claude follows. That part is titled "Old patterns".